Each environment has its own Helm release name, namespace and sandbox values file in a Kubernetes deployment of self-hosted Claude Managed Agents, so a database restore starts sandboxes one environment at a time. Every run restarts the dispatcher, and the step removes for good the `/workspace` files of sessions newer than the backup. The runs happen from the old archive's top directory and deploy the sandbox chart, `kubernetes/chart`, shown here for an environment whose release and namespace are both `cma`:

```bash
helm upgrade cma kubernetes/chart --namespace cma -f cma-values.yaml --wait
```